Claude Sonnet 3 (`claude-3-sonnet-20240229`) was retired on Jul 21, 2025, along with Claude 2.1 (`claude-2.1`) and Claude 2.0 (`claude-2.0`). Claude Sonnet 3.5 lasted until Oct 28, 2025, when both of its IDs, `claude-3-5-sonnet-20240620` and `claude-3-5-sonnet-20241022`, were retired. These retirements apply on the Claude API, Claude Platform on AWS, Claude Models on Google Cloud (Anthropic managed) and Microsoft Foundry, while Amazon Bedrock and Google managed Google Cloud set their own dates.